**What keep-alive requests saved on Claude Sonnet 5.5**

A keep-alive request is an extra call, sent with `max_tokens: 1` in Anthropic's tests, that refreshes a 5-minute prompt cache entry during a pause. On the 20-issue triage benchmark with Claude Sonnet 5.5, this approach averaged 16% below the 1-hour cache setting when 5% of turns were paused, and 8% below when 10% were. Those pauses ran 6 to 32 minutes. The advantage reversed when every turn was preceded by a pause of 6 minutes or longer: the 1-hour setting was then cheaper.